Twenty files is the most that a single Claude chat accepts, and none of them may exceed 500MB. A PDF attached to the chat can run to 1000 pages at most, while an image can be no larger than 8000x8000 pixels. Meeting all of these chat upload limits is not always the whole story, because the length of the extracted content may bring further token limits into play.